An HVAC field-service company displays each access event from Anthropic as a full JSON record with a padlock icon beside every field once the event passes its check. The developer is unsure whether all of those padlocks are earned.

Some are not. In Claude Platform's Access Transparency transparency log (beta, read through the Compliance API), each event is committed as a leaf, a deterministic serialization of its documented fields, and a leaf version determines which fields are included. Proofs cover only those leaf fields. A field that is served on the event but included in no leaf version, such as `workspace_uuid`, falls outside the proof.

The same applies to new fields. One added to events later becomes covered only once a leaf version includes it. The display should put padlocks on leaf fields alone and treat any newly appearing field as unproven until then.